**Q: What goes wrong if I pick the wrong effort level for Claude?**

Anthropic's article on reducing cost with Claude Platform says effort, the setting for how hard Claude works, can be miscalibrated in either direction. Too high, and Claude can over-think: it deliberates longer than the task warrants, which adds cost and latency and can degrade answer quality, because deliberation only helps while there is still evidence to find. Too low, and Claude stops before it has enough evidence. It makes fewer tool calls, so it may answer from the first search result instead of the third, thinks less on hard steps, and skips the check it would normally run on its own. Such an answer looks finished but is built on partial information.